Fixing a bug, clarifying wording, making an editorial edit, adding a test or writing a new example for an existing Model Context Protocol (MCP) feature needs only an ordinary pull request. A schema fix qualifies too, provided it leaves behavior unchanged. Amending the governance document has its own path, the amendment procedure. None of these takes a Specification Enhancement Proposal (SEP), the project's design document for features and processes. In doubtful cases, a question in the MCP Discord comes before anything else.